When a Claude Tag Bundle was created and when it was last changed can both be read through the Anthropic Terraform provider (public beta). The creation time is in `created_at`, and the time of the last change is in `updated_at`. Alongside `id`, `display_name`, `description` and `instructions`, they form the six read-only String attributes of every entry in `items`, the list returned by the `anthropic_beta_claude_tag_bundles` data source.